In a Claude Enterprise audit log, the events `org_public_mobile_apps_enabled`, `org_public_mobile_apps_disabled`, `org_managed_mobile_apps_enabled`, and `org_managed_mobile_apps_disabled` mark a change to the organization's mobile access option. The same kind of change shows up in the Compliance API as `claude_organization_settings_updated`. Neither place holds an entry for each time a user was blocked. What these events track is the organization-wide Mobile app restriction setting, which governs Claude Mobile apps and Claude in mobile browsers.